The cloud admin handles the Google Cloud side of Enterprise Frontier Safeguards (EFS, beta) on Claude Models on Google Cloud (Anthropic managed). This person runs a setup file from the Claude Console, which creates the Google Cloud Storage bucket and a key and gives Anthropic access. In the Claude Console, an Organization Admin connects the bucket, turns EFS on per workspace and attaches any key. Your reviewers then review Safety Cases.